# Artifact activity in the Claude API's beta organization Analytics API

The beta organization Analytics API reports artifact creation through an object named `BetaAnalyticsArtifactActivity`. One such object covers one bucket on one day, and a bucket is a pair of values, (`artifact_type`, `is_shared`).

Both halves of that pair have few possible values. The artifact type is a canonical MIME type with 8 values, one of which is `other`. The second half separates shared artifacts from private ones. Crossing the two produces what Anthropic's reference calls a small finite cube. For that reason the response holds the full set of non-empty buckets. It is not a ranked list, and it is not paginated.

The `text/html` type needs care when it is read over time. Artifacts from Claude Code and from Cowork report under `text/html`, and they are counted from 2026-08-17 onward. Days before that date contain claude.ai chat artifacts only.

Rows can be divided further with the `group_by[]` parameter. Its dimensions are defined by this type:

```
BetaAnalyticsArtifactGroupBy = "product" or "rbac_group_id" or "user_id"
```

When a grouping such as `group_by[]=product` is applied, each row is split by the flat group keys, and the counts are scoped to that cut. A row in a grouped response therefore describes a type, a sharing state and a group key together, and its counts cover only that combination.